**Q: We're building a Remote Control client, and some slash commands only make sense in a terminal. Do we need to hard-code a list of commands to hide?**

You don't need your own list. Version 0.3.229 of the Claude Agent SDK for TypeScript added `terminal_slash_commands` to the system init message. It was added so that Remote Control clients can hide terminal-oriented commands.

Read `terminal_slash_commands` when the init message arrives and use it to filter the commands your client displays. The hiding is the client's job, and the field supplies the information for it. Init messages from versions before 0.3.229 do not carry this field, so allow for its absence if you support older releases.